**`reply_mode` reads may lag behind a Slack choice**

`reply_mode` on a Claude Tag channel can read `null` while a mode is in effect. This happens when a person chose a mode in Slack that wasn't stored, for instance before the channel was set up. The chosen mode applies during that time, and a later read can return it in place of `null`. Two reads of one channel can therefore differ. The behavior belongs to the Claude Tag API, which is in beta and available to Claude Enterprise organizations only.